**How does booking work with Checkatrade Express in Claude?**

Checkatrade Express is the set of fixed-price options that the Checkatrade plugin lets Claude offer for common, straightforward jobs such as boiler servicing or a gas safety certificate (CP12). Claude can guide you through booking one from start to finish. The plugin's listing describes three parts: Claude collects your details, gathers the time slots that suit you, and hands you off to secure payment. Someone booking central heating maintenance, for instance, would give Claude their details and convenient times, and would then be passed to the payment step.